**How restricted changes affect adding and re-adding plugins**

"Organizations with restricted changes" is the group named in the warning that some organizations can't add plugins to a Claude Tag Bundle, the object that gives Claude tools in Slack. The group includes organizations that store data outside the US. The restriction matters for removals too: after taking plugins out of a Bundle with the Claude Tag API, an organization in this group might be unable to add any of them back. That API is in beta and serves only Claude Enterprise organizations.